**`toolUseBlock` and `unrestrictedPaths` in the Anthropic TypeScript SDK**

`toolUseBlock` and `unrestrictedPaths` are two older names that the Anthropic TypeScript SDK (`@anthropic-ai/sdk`) treats differently. `toolUseBlock` is kept as a `@deprecated` alias for `toolUse`. `unrestrictedPaths`, an option on the environment worker, throws when it is passed. The CLAUDE.md of anthropics/anthropic-sdk-typescript explains that the option's old behavior can't be honored at all.